Two things make a security scan's results expire: the codebase changes weekly, and newer model generations catch vulnerabilities that earlier ones missed. A scan run once before a release or audit leaves the code written afterward covered only by whatever PR review caught. The alternative is a scheduled scan that starts without a person invoking it and routes its findings through the gates every other code change passes. This argument for recurring codebase scans comes from Anthropic's AI-native SDLC playbook, published August 21, 2026.